On paper, a retailer's legal team holds firm on one contract term. In practice, its lead lawyer keeps approving the same exception, deal after deal, and nobody updates the written position. The `commercial-legal` plugin in Anthropic's claude-for-legal repository includes an agent for this gap, called `playbook-monitor`. The playbook is the team's recorded set of contract positions, and a deviation is a departure from one of them. The agent watches for patterns: if the user approves the same deviation five times, it proposes updating the playbook to match how the team actually practices. It makes a proposal, and the lawyer approves or rejects it with `/commercial-legal:review-proposals`. The practice profile template carries the related settings:

```
pattern_threshold: 5
lookback_months: 12
```